# How to run a technical debt audit with the Engineering plugin

The `tech-debt` skill exists to identify, categorize and prioritize technical debt systematically. It ships with the Engineering plugin in Anthropic's anthropics/knowledge-work-plugins repository on GitHub, at `engineering/skills/tech-debt/SKILL.md`.

**Step 1: Install the plugin.**

```bash
claude plugin marketplace add anthropics/knowledge-work-plugins
claude plugin install engineering@knowledge-work-plugins
```

**Step 2: Make a request that matches the skill.** Its description lists "tech debt", "technical debt audit", "what should we refactor" and "code health" as trigger phrases. Questions about code quality, refactoring priorities or a maintenance backlog are listed as triggers too. A request could be as short as "Run a technical debt audit on this service."

**Step 3: Check the three scores on each item.** The skill rates every piece of debt on a 1-5 scale for Impact, Risk and Effort. Impact measures how much the item slows the team down, Risk captures what happens if nobody fixes it, and Effort reflects how hard the fix is. Read Effort in the opposite direction from the other two, because the skill inverts it: an easier fix earns a higher priority.

**Step 4: Review the deliverable.** The skill instructs Claude to produce a prioritized list of debt items. Confirm that it contains these parts:

- estimated effort;
- a business justification for each item;
- a phased remediation plan.

The remediation plan has one stated condition, which is that it can be done alongside feature work.